**Q: I'm a PM with a feature idea that nobody seems to get from my written spec. Can Claude make something people can actually click through?**

Yes, Claude Design does that. You describe the feature in a conversation, and Claude builds a prototype that your team can open and try. A feature idea is easier to judge when people can click through it themselves.

How closely the prototype resembles your product depends on what Claude has to work with. If Claude has your design system, which keeps your colors, type and components in one place in Claude, it builds the prototype from your own components, such as your product's real buttons and forms. Review the result and check the details before you share it, since Claude may have made assumptions.